**Negligence and its relatives in the claim-chart skill's templates**

The Litigation Counsel plugin in Anthropic's claude-for-legal repository includes a claim-chart skill whose file `element-templates.md` groups three templates under "Tort — negligence and related." All three are baselines, to be confirmed against the pattern jury instruction or statute of the user's jurisdiction.

Ordinary negligence has five elements, drawn from the Restatement (Second) of Torts §§ 281, 328A and from CACI 400, a California pattern jury instruction. They are duty of care, breach of duty, actual cause (also called cause in fact), proximate cause (also called legal cause), and damages. Two caveats follow. Whether a jurisdiction applies contributory or comparative negligence affects how the chart works as a defense, and in some jurisdictions emotional distress damages cannot be recovered without physical injury.

Negligence per se is organized around a legal rule that the defendant broke. Its first two elements are the violation of a statute, ordinance, or regulation and proximate causation of the plaintiff's injury by that violation. The other two concern the statute's purpose: the plaintiff must fall within the class of persons it was designed to protect, and the harm must be of the type it was designed to prevent.

Gross negligence or recklessness keeps duty of care and damages, merges actual and proximate cause into a single element, and replaces ordinary breach with "An extreme departure from the standard of care." That yields four elements. According to the template, the claim is often relevant to defeating contractual limitations of liability and to supporting punitive damages, and its definition varies meaningfully from one jurisdiction to another.